Priya runs an internal inventory service, and her colleagues want Claude to query it from their Slack channels. Her first idea was to create a long-lived password for Claude and store it somewhere Claude could read it.

Claude Tag's Federated agent access removes the need for that stored secret. When Claude calls a system connected this way, it proves who it is with a signed identity token instead of a stored credential. The token is a JSON Web Token (JWT) that names the organization and the agent making the request.

Priya connects her system in the console as a gateway, an AWS role, a Google Cloud identity, or an authorization server. She then configures the verifying side to check the token's signature, issuer, and expiry. She also checks the subject (`sub`), because one issuer serves every Claude Tag organization.